**Capability reference: what the Claude Compliance API offers beyond the Activity Feed**

The Activity Feed reports events, and the Compliance API has further capabilities alongside it. Four groups are described here.

**Stored content.** For claude.ai organizations in a Claude Enterprise tenant, the API reads chat content, files, and project attachments. It also deletes chats, files, and projects on demand. Both reading and deleting require a Compliance Access Key; an Admin API key does not qualify.

**Sessions.** Users run sessions in Claude apps and agents such as Cowork and Claude Code. The API lists those sessions and retrieves their transcripts, again with a Compliance Access Key and for Claude Enterprise data only. Local sessions take place on users' machines. Remote sessions include Cowork sessions started on claude.ai web or mobile.

**Directory and settings.** A Claude Enterprise tenant has one parent organization, the top-level container that centralizes identity, with claude.ai and Claude Console organizations linked to it. The API enumerates the linked organizations, members, roles, and directory groups, and it reads the effective settings in force for each organization. With a key that covers the parent organization, the directory endpoints return data from linked organizations of both kinds.

**Security posture.** Changes on the Security posture page can be brought into a SIEM (a security information and event management system) and other security tools by way of the Compliance API.

All `/v1/compliance/*` endpoints draw on a shared limit of 600 requests per minute for each parent organization, and the remote session endpoints carry a second request budget on top.